Opening a prompt with a direct action verb and spelling out the task specifically removes the need for Claude to guess what is being asked. Both habits follow from one way of thinking about the model, which Claude Academy's "Building with the Claude API" course recommends for the best responses: regard Claude as a capable assistant that needs clear direction from the person writing the prompt.